**platform-cli (Ultralytics YOLO plugin)**

`platform-cli` is one of the skills in the Ultralytics YOLO plugin on the Claude marketplace. Its description says to use it when operating Ultralytics Platform from a terminal, a script or app code. It covers the `ul cloud` command-line interface, whose commands name a resource, then an operation, then key=value arguments:

```
ul cloud RESOURCE OPERATION key=value
```

The skill also covers the Python SDK, published on PyPI as `ultralytics-platform`.